Bundled scripts in an Agent Skill, the programs shipped alongside the `SKILL.md` instructions that Claude reads, are held to three standards before sharing. They should solve problems themselves and not defer them to Claude. Their error handling should be explicit and helpful. They should also come with clear documentation. A validation script that reports "Field 'signature_date' not found. Available fields: customer_name, order_total, signature_date_signed" illustrates a specific message that helps Claude fix the issue.